**`tool_change` events and the `mid-conversation-tool-changes-2026-07-01` beta**

`tool_change` events entered the Anthropic TypeScript SDK in version 0.115.0 on 2026-07-24, together with tool addition blocks and tool removal blocks. The beta value `mid-conversation-tool-changes-2026-07-01` was added separately, two weeks later, in version 0.116.0 on 2026-08-07. The date inside the beta's name, 2026-07-01, differs from the date on which the SDK added it.